A file hidden by a read-deny glob on Linux stays hidden whichever symlink leads to it, because Anthropic Sandbox Runtime (srt) follows symlinked directories when expanding `denyRead` and mounts on the real path (bubblewrap, from version 0.12, will not mount on a symlink). Links that resolve to nothing are skipped. Links pointing back up the tree are never descended, and they deny their target only if the link itself matches. By contrast, an `allowRead` glob matches the link itself rather than expanding through it.